The YouTube Analytics - Automations.app plugin, offered in the Claude marketplace, names three tasks in its listing beyond general channel analysis. It compares YouTube Shorts with long-form videos, and the listing specifies that this comparison is made carefully. It designs tests of video titles and thumbnails. It also measures website traffic, with the stated condition that it does so without overstating attribution, meaning the credit assigned for where that traffic came from.